Using protected health information (PHI) with a Claude model that requires 30-day retention calls for a conversation with your Anthropic account team about a separate HIPAA-ready organization. Wait for them to confirm that it's ready before any PHI is sent. The workspace for customers who don't qualify for zero data retention (ZDR) can be the wrong route: an organization admin enables 30-day retention there, and PHI must not pass through it if your Business Associate Agreement (BAA) covers PHI only when ZDR is used.